**Q: Does model support for task budgets differ between the two Google Cloud offerings? We also have a Foundry deployment hosted on Anthropic.**

All three share one list. Task budgets, the advisory token budget for an agentic loop, are in beta through the Messages API on Claude Models on Google Cloud (Anthropic managed), Claude Models on Google Cloud (Google managed) and Microsoft Foundry (hosted on Anthropic). The same 14 models are supported on each:

- Claude Fable 5.2, Claude Fable 5.1, Claude Fable 5
- Claude Mythos 5.2, Claude Mythos 5.1, Claude Mythos 5
- Claude Opus 5.6, Claude Opus 5.5, Claude Opus 5, Claude Opus 4.8, Claude Opus 4.7
- Claude Sonnet 5.6, Claude Sonnet 5.5
- Claude Haiku 5.5

Microsoft Foundry (hosted on Azure) is separate and supports fewer models.